**`anthropic-version`, `starting_at`, and other names that survive migration**

`anthropic-version` is sent the same way to Claude's legacy Usage and Cost API and to the beta Usage and Cost Analytics API, and the credential carries over too. The parameter names `starting_at` and `ending_at` are identical in both, array parameters still end in `[]`, and the fields for pagination, tokens, and cost keep their names. On the usage endpoint, the bucket widths remain `1m`, `1h`, and `1d`, although the parameter that takes them is now `time_bucket_width`.